After switching her shipping-FAQ bot to referenced answers, Noor notices that customers see only an opening fragment such as "I can explain why you don't see tracking yet:" and nothing more. Her Python code prints only the first item of the response.

With the Claude API's citations feature enabled, the response includes structured citation data along with the text, and the answer is split into several text blocks in `response.content`. A block backed by a supplied document carries a `citations` list, which can hold more than one citation. In the Claude Cookbook's example with `claude-sonnet-5-5`, the answer had three blocks, and the middle one held two citations. Noor needs to walk through every block:

```python
answer = ""
for content in response.content:
    if content.type == "text":
        answer += content.text
        if hasattr(content, "citations") and content.citations:
            for citation in content.citations:
                print(citation.document_title, citation.cited_text)
```

Joining the blocks restores the full reply.